# Tracing one PHP request from email text to `var_dump`

Follow a single call to `claude-opus-5-6` through the Claude PHP SDK. It uses structured outputs with a raw schema, meaning plain JSON Schema written as a PHP array, to pull four fields from an email.

```php
use Anthropic\Messages\OutputConfig;
use Anthropic\Messages\JSONOutputFormat;

$client = new Client();

$message = $client->messages->create(
    maxTokens: 1024,
    messages: [
        [
            'role' => 'user',
            'content' => 'Extract the key information from this email: '
                . 'John Smith (john@example.com) is interested in our Enterprise plan '
                . 'and wants to schedule a demo for next Tuesday at 2pm.',
        ],
    ],
    model: 'claude-opus-5-6',
    outputConfig: OutputConfig::with(format: JSONOutputFormat::with(schema: [
        'type' => 'object',
        'properties' => [
            'name' => ['type' => 'string'],
            'email' => ['type' => 'string'],
            'plan_interest' => ['type' => 'string'],
            'demo_requested' => ['type' => 'boolean'],
        ],
        'required' => ['name', 'email', 'plan_interest', 'demo_requested'],
        'additionalProperties' => false,
    ])),
);

$textBlock = array_find($message->content, static fn ($block): bool => $block instanceof \Anthropic\Messages\TextBlock)
    ?? throw new \RuntimeException('Expected a text block in the response.');
$contact = json_decode($textBlock->text, associative: true);
var_dump($contact);
```

**Going out.** `create()` receives four named arguments: `maxTokens:`, `messages:`, `model:` and `outputConfig:`. Each message is an array with a `'role'` and a `'content'` key. The last argument is what turns on structured outputs: the associative array passes into `JSONOutputFormat::with()`, and that object passes into `OutputConfig::with()`, both imported from `Anthropic\Messages`.

**Coming back.** `array_find` returns the block that is a `TextBlock`. If there is none, the `?? throw` expression stops the script with an exception, so the failure is visible. `json_decode()` then converts the block's text to an array.

**The result.**

```text
array(4) {
  ["name"]=>
  string(10) "John Smith"
  ["email"]=>
  string(16) "john@example.com"
  ["plan_interest"]=>
  string(10) "Enterprise"
  ["demo_requested"]=>
  bool(true)
}
```

Three values are strings, as the schema required. The email's sentence about scheduling a demo became `demo_requested`, and `bool(true)` shows that it decoded to an actual boolean that PHP can test directly.